Agents in a dynamic workflow run wait when the run already has as many agents at once as a self-hosted Claude Managed Agents server permits. That number is `64` by default and comes from `workflows.max_live_threads_per_run` (`CMA_WORKFLOWS__MAX_LIVE_THREADS_PER_RUN`). A second ceiling, `128` by default, covers the agents of all runs in one session and comes from `workflows.max_live_threads` (`CMA_WORKFLOWS__MAX_LIVE_THREADS`). Those agents use up none of the `limits.max_live_subagent_threads` allowance for subagent threads. Neither value can go below `1`, and the upper bound is `128` on `store.backend: memory` and `2000` on `postgres`.